The Claude Console, at `platform.claude.com`, is the management console for Claude Models on Google Cloud (Anthropic managed), and you open it from the Google Cloud console. That offering also comes with a new Anthropic organization for your project. Claude Models on Google Cloud (Google managed) differs on both counts: it involves no Anthropic organization, and its management console is the Google Cloud console itself.